A podcast-hosting service lets creators log in with Claude accounts. Its Python server loads an identity token from disk once at startup and keeps it in a global variable. A reviewer notices that the file on disk has since changed while the server still holds the old contents.

That token is the client assertion used by Sign in with Claude (beta): a short-lived JSON Web Token (JWT) from the developer's identity provider that authenticates the app to `auth.claude.com`. The file holding it rotates, so the fix is to read it anew for every call. The `CLIENT_ASSERTION_FILE` environment variable holds the file's path, not the token:

```python
import os
from pathlib import Path


def client_assertion() -> str:
    return Path(os.environ["CLIENT_ASSERTION_FILE"]).read_text().strip()
```

Each request that needs the assertion calls this function, replacing the cached global.